Onboarding calls, for a platform that offers Enterprise Frontier Safeguards (EFS) to its customers on Claude Platform, are the user profile calls and the eligibility list calls used to onboard a customer. They accept a credential for any workspace in the organization that carries the customers' traffic. The condition on the credential is therefore the organization that its workspace belongs to, and one particular workspace within that organization isn't required.